Each time her Ruby recipe-scaling tool starts getting authentication errors from the Claude API, a developer goes through the whole terminal sign-in again. She would like a quicker fix, and one that doesn't leave a secret in her scrollback.

The Anthropic Ruby SDK doesn't renew the access token that `ant auth login` stores, but one command does:

```bash
ant auth print-credentials --access-token > /dev/null
```

When the stored token has already expired, or will expire within 2 minutes, this command renews it and saves the new one. The `> /dev/null` redirect discards the output, which keeps the token out of her terminal and logs. If the command warns that it couldn't renew the token, the full sign-in is needed, and she runs `ant auth login` again.